**Short posts and a stated time zone for scheduled metrics**

Recurring metric posts stay brief when the person setting them up says what format they should take. The time zone should be spelled out in the same request, alongside a schedule such as every morning. Both pieces of advice apply to routines, the scheduled tasks through which Claude Tag runs a data warehouse query and posts the chart for a team.